An employer hiring outside the United States should not read the at-will clause, the FLSA exempt status or the 401(k) mention in an offer draft as settled wording. These three are US terms, and in other countries they only hold the place of whatever the equivalent local terms are. This caution comes from the legal reminder at the top of the offer letter template that the job-post-builder skill in Anthropic's Small Business plugin uses.